`thinking: {"type": "disabled"}` is not accepted by Claude Sonnet 5.5 on the Claude API. The request fails with a 400 `invalid_request_error`:

```text
To turn thinking off on this model, send "thinking": {"type": "between_tools"} instead of {"type": "disabled"}. The model does not think before responding. The short updates it writes between tool calls come back as thinking blocks.
```

Claude Sonnet 5.5 takes `"between_tools"` in place of `"disabled"`. Resend the request with `{"type": "between_tools"}` and an effort of `high` or lower.